**Self-test: request types in Anthropic's C# SDK for the Claude API**

Answer each item before reading the key.

1. A method builds tool definitions for `client.Messages.Create` and tries to reuse the same typed collection for `client.Messages.CountTokens`, the call that counts input tokens. Why might the build fail?
2. A system prompt's `TextBlockParam` can carry `CacheControl`, the prompt caching marker. Name two other places where that property exists.
3. True or false: `Effort.Max` must be wrapped in an `ApiEnum<string, Effort>` before it is assigned to `OutputConfig.Effort`.
4. Which of these is not a variant of `DocumentBlockParamSource`: `UrlPdfSource`, `PlainTextSource`, `TextBlockParam`, `FileDocumentSource`?

**Key**

1. The two parameter classes declare `Tools` with different unions. `MessageCreateParams.Tools` uses `ToolUnion`, while `MessageCountTokensParams.Tools` uses `MessageCountTokensTool`. The compiler points out the difference whenever it matters.
2. Tool definitions have it as `Tool.CacheControl`, and the request has it at the top level as `MessageCreateParams.CacheControl`.
3. False. `ApiEnum<string, Effort>` defines an implicit conversion from the enum, so the effort level is assigned directly:

```csharp
OutputConfig = new OutputConfig { Effort = Effort.Max },
```

4. `TextBlockParam` is the odd one out, since it is a content block and not a document source. A document is attached to a user message as a `DocumentBlockParam`, and its `Source` takes one of five types: `Base64PdfSource`, `UrlPdfSource`, `PlainTextSource`, `ContentBlockSource` or `FileDocumentSource`.